# Questions from a front-end developer about progress updates

These answers cover progress updates on the Messages API, using Claude Sonnet 5.6 as the example. The display setting is in beta and needs `thinking.display` set to `"updates"` plus the `thinking-display-updates-2026-08-18` beta. An update is a short note between tool calls for the person watching the agent.

**The stream went still, then an update arrived. Should I report a stall?**
A wait of several seconds ahead of an update is ordinary streaming behavior for Claude Sonnet 5.6 and the other supported models, so the interface shouldn't treat it as a fault.

**Will I get one note for every tool call?**
Don't rely on it. Claude Sonnet 5.6 produces updates less often as effort rises, and less often during lengthy runs of consecutive calls.

**Is the status line showing reasoning?**
No. Reasoning between tool calls is a separate feature named interleaved thinking. A given response might contain that reasoning, progress updates, or both, and the `"updates"` value leaves reasoning blocks empty.

**Why was the final block an update saying that the response stopped early?**
The response was interrupted. When output from Claude Sonnet 5.6 is cut off, it can close with a progress update that states this, so don't assume that a tool call follows every update.

**What is the feature's data retention status?**
Requests to `/v1/messages` with `thinking` are the applicable endpoint, and progress updates there are eligible for zero data retention. Covered Models are subject to restrictions.